**Starting Claude Code in fullscreen from the shell or settings**

To have Claude Code come up in fullscreen rendering, where scrolling happens inside Claude Code with the mouse or PageUp, an environment variable can be in place before launch. The `env` block of `~/.claude/settings.json` is one home for it:

```json
{"env": {"CLAUDE_CODE_NO_FLICKER": "1"}}
```

Bash and Zsh users can type `CLAUDE_CODE_NO_FLICKER=1 claude`, and PowerShell users can type `$env:CLAUDE_CODE_NO_FLICKER = "1"; claude`. All three forms set the same variable, `CLAUDE_CODE_NO_FLICKER`. Screen reader mode is excluded, since it uses plain scrolling text outside attached background sessions.